A backend developer at a publishing house sends one request that changes several settings on a Claude API workspace. It comes back as a conflict, and he can't tell whether everything failed or only part of it.

The response is the 409 `workspace_changed_concurrently` error from the Claude API's beta Workspaces endpoints, returned when another request changed the Workspace. The setting named in `field` was left as it is, but other changes in his request may be in place. The error's `message` tells him which of those other changes are in place.

His next step is to read the Workspace and see its current state:

```
GET /v1/organizations/workspaces/{workspace_id}
```

If he still wants the refused change after looking, he sends the request again:

```
POST /v1/organizations/workspaces/{workspace_id}
```